Andy Fang, co-founder and CTO of DoorDash, said in Anthropic's Office Hours interview with Boris Cherny that a lot more security-related issues were cropping up, across the industry and not just at DoorDash. His conclusion was that teams need to figure out how to get AI to help catch these issues before code ships to production. He described keeping up as capabilities and throughput increase as "kind of like a cat and mouse game."